Hana, a mobile developer, wants to install straight from a repository a coworker mentioned. In a Claude Code session she submits `/plugin install https://hana@git.example.com/team/tools.git` while Claude is still working on a task, and gets a message of the form `Marketplace "<name>" not found`.

A marketplace is a catalog that Claude Code installs plugins from. When the argument to `/plugin install` is a git address, such as `owner/repo`, two things need checking. She should type the command while Claude is idle, and she should omit any username from an `https://` address:

```text
/plugin install https://git.example.com/team/tools.git
```

Her version matters too. Before v2.1.337, Claude Code showed this message even when the command was typed. On those versions she needs the method for adding a marketplace and installing in one command.